Lena, a data engineer, wants to stop Claude Code from adding its plugin to her editor and would rather flip a menu switch than edit JSON. She opens `/config` in a plain system terminal and cannot find the option she expected.

The setting she needs is the global config key `autoInstallIdeExtension`, which decides whether `/ide` installs the Claude Code IDE extension. In `/config` it is labeled **Auto-install IDE extension**, and it shows up when Claude Code runs inside a VS Code or JetBrains terminal. Lena should start `claude` from her editor's integrated terminal, type `/config`, and turn that entry off.

She can also skip the menu and write the value by hand in `~/.claude.json`, since Claude Code ignores the key in `settings.json`:

```json
{
  "autoInstallIdeExtension": false
}
```